**Can I find out whether a person or our CI pipeline created a given plugin?**

Often, yes, through `created_by` on the Claude Enterprise Plugins API plugin object. A person working in claude.ai appears like this, though `email_address` might be `null`:

```json
{"type": "user_actor", "user_id": "user_...", "email_address": "..."}
```

A plugin created with an API key, as a pipeline would do, appears as:

```json
{"type": "api_actor", "api_key_id": "apikey_..."}
```

Your parser needs two more cases. Actor types beyond these might show up, so branch on `type` and include a fallback. The whole field is also `null` when no creator was recorded, which happens, for example, with plugins synchronized from Git.